Fixing a bug, generating a targeted piece of code, analyzing data, creating content, interpreting visual input, and using tools as an agent are examples of well-scoped work. When coding, agent, or enterprise workloads of this kind call for both speed and capability, the suggested first model to test on Claude Platform is Claude Sonnet 5.6.